**The failed `tool_result` dict in Python, key by key**

A failed `tool_result` for the Claude API has four keys. `type` names the block, `tool_use_id` repeats the `id` of the `tool_use` block being answered, `content` carries the exception text, and `is_error` is `True`. A successful result differs only in lacking that flag. Both the flag and the text reach Claude.

```python
{
    "type": "tool_result",
    "tool_use_id": block.id,
    "content": str(exc),
    "is_error": True,
}
```